**Q: I'm new to the Claude API. How do I change the text that explains what a service account is for, and how would I erase it completely?**

That text is the `description` field, set in the body of the Update Service Account request, `POST /v1/organizations/service_accounts/{service_account_id}`. It is optional, accepts a string or `null`, and has a maximum length of 2000. A string replaces the current description:

```json
{ "description": "Runs the CI deploy pipeline" }
```

Sending `null` clears it, and the field is then stored as an empty string:

```json
{ "description": null }
```

If you leave `description` out of the body, the existing text stays unchanged. The request needs an OAuth access token with the `org:admin` scope; Admin API keys are not accepted, and archived accounts cannot be updated.